**A result slightly older than the time you asked for**

You ask the Claude Compliance API (Claude Enterprise) for remote sessions active since 08:00, and one entry shows its last activity just before that. This is expected, because the list can include sessions last active shortly ahead of the bound. Results run from least to most recently active, and a parser written for the default newest-created-first listing sees identical fields. The sort is `order_by=updated_at`, and the field behind it, `updated_at`, records when the session's transcript last had activity.